**Q: What does "zero-touch connector setup" mean in Claude?**

It is Anthropic's phrase for what the end user experiences under Claude's enterprise-managed authorization for MCP (Model Context Protocol) connectors. An admin authorizes a connector once. Users then inherit access through the groups and roles they already have in the organization's identity provider (IdP). When someone opens Claude for the first time, the connector is already there. "Zero-touch" describes the end user's side only: the admin still does the one-time authorization, and which users get access follows from their existing IdP groups and roles.